**"Explain the why" in Agent Skill instructions**

"Explain the why" is a guideline for writing and revising an Agent Skill's instructions. It favors reasoning-based wording, in the form "Do X because Y tends to cause Z", over rigid directives in the form "ALWAYS do X, NEVER do Y". The stated rationale is that instructions are followed more reliably when their purpose is understood. Include this guideline in the prompt when asking an LLM to propose changes to the skill's `SKILL.md` from eval results.